**Responses with no `content` blocks in async loops**

A response with no blocks in `content` can be the one that ends Claude's turn while an async tool call runs on the Claude API. Loops that store every response should test for it and leave it out of `messages`. The API won't reject it when the late result (the call's delayed output) comes after it. The risk is behavioral: Claude might call the `wait` tool and not report the result.